**Question:** If I lock `sshHostAllowlist` down to two servers, does that stop our staff from SSHing anywhere else from their laptops?

**Answer:** No. In Claude Desktop on third-party (3P), `sshHostAllowlist` limits only which hosts Claude Desktop connects to for SSH remote sessions, the Code sessions whose Claude Code engine runs on another machine (available in version 1.40609.0 or later). It doesn't limit what the device can reach over SSH from a terminal, so the setting leaves a user's terminal connections to other hosts unrestricted. To restrict those, or wherever you need a hard boundary, use network controls.